**Questions and answers: what `/ramp` and `/draft` take from the legal-clinic setup**

In the legal-clinic plugin of anthropics/claude-for-legal, a supervising professor's `cold-start-interview` produces a practice profile that later commands read. Two of those commands are `/ramp`, which onboards students, and `/draft`, which produces first drafts.

**What does `/ramp` teach?**
It teaches what the interview drew from the clinic handbook: clinic procedures, case management conventions, student expectations and ethical reminders. The stated goal is that students get a guided walkthrough instead of a PDF they skim.

**How does `/ramp` find the handbook?**
The practice profile has a Handbook path section recording where the ingested handbook lives, and `/ramp` reads it from there.

**Why does the profile record the semester?**
The Semester section notes when students turn over. That tells `/ramp` when it will be needed and tells `/semester-handoff` when it will be triggered.

**Where does `/draft` get local formatting?**
The professor's filing guides and local court rules supply it. From them the interview captures caption format, service requirements and local motion practice quirks, which `/draft` applies so that first drafts aim to be jurisdictionally correct from the start.

**Is such a draft presented as finished work?**
No. The plugin's output safeguards specify that every output carries this label: "[AI-ASSISTED DRAFT — requires student analysis and attorney review]".

**Do drafts carry an ethical reminder too?**
The safeguards call for ethical reminders calibrated to the task, and the example they give concerns drafting: `/draft` outputs remind users about ABA Formal Op. 512 supervision requirements.